**Q: I'd guess `phone:read:fax_log` is the Zoom Phone scope for getting a fax log's details, going by the name. Is it?**

The name points the wrong way. `phone:read:fax_log` belongs to the "Download fax file" endpoint, which lists `phone:read:fax_log`, `phone:read:fax_log:admin` and `phone:read:fax_log:master`. "Get fax log details" uses the `list_fax_log` resource, specifically `phone:read:list_fax_log:admin` or `phone:read:list_fax_log:master`. An app that looks up a log's details and then downloads the fax file needs a scope from each family, such as `phone:read:list_fax_log:admin` together with `phone:read:fax_log:admin`. These assignments come from the granular OAuth scopes reference in the Zoom plugin's oauth skill, in anthropics/knowledge-work-plugins.